Preparing for the day, summarizing email and drafting in one's own voice and tone can each begin with a plain request to Claude. A user might ask "what do I need to prepare for tomorrow's meetings?", or say "draft an email introducing myself to the new team", or request "every morning, summarize all tech newsletters I received this week". These three prompts are examples from the Claude marketplace listing of the Superhuman Mail plugin.